**Catching Sandbox fields that the cluster would drop**

A cluster's served schema might reject the Sandbox that a CMA session needs, or accept it while discarding a field. Either outcome fails validation when `cma-dispatcher` runs with `-claim-mode` `direct`, since not a single field may be lost. The object tested is the Sandbox as it would be built from the SandboxTemplate, nonce Secret reference and all. The test is the dry-run create among the dispatcher's direct-path preflight checks.